An administrator planning to take a Slack channel out of service, or to cut the connection to a workspace, should first export whichever transcripts the organization has to keep. Deleting the channel in Slack, disconnecting the workspace or Enterprise Grid, or uninstalling the Slack app from a workspace deletes them. So does removing the channel from Claude Tag, except for what a channel removal leaves. The records at stake are Claude Tag session transcripts, which have no default retention period and which Claude Enterprise organizations read through the Compliance API.